**Why some hooks still run after a developer disables hooks**

A developer may switch hooks off in their own Claude Code settings and still see hooks firing. The survivors are the organization's managed hooks, hooks from the Agent SDK, and hooks belonging to plugins that managed settings force-enable through `enabledPlugins`. This is how `"disableAllHooks": true` behaves when it comes from a user, project or local file and not from managed settings. From such a file it stops project and local hooks, and it stops user and plugin hooks in most cases.